**Lowering exfiltration risk when an agent browses**

To reduce the risk of data exfiltration, Claude Managed Agents stopped letting an agent retrieve addresses that the session had not yet seen. An agent can still follow a trail: a user names a page, a `web_search` result offers another, and a previously fetched page links to a third. Each of those URLs is eligible because it already appeared. This behavior belongs to the `web_fetch` tool and took effect on October 7, 2026. A developer who wants a known URL read should send it as text in a `user.message` event.